**How to start using Claude at an investment firm, in five steps**

Anthropic's guide "The AI investment firm" recommends the following sequence for a firm that is getting started.

1. **Pick one process.** Choose something the team already measures. The guide names three common first choices: reconciliation, the month-end close and the earnings-night model update.

2. **Record the baseline.** Write down two things about the process as it runs today: how long the work takes and how often it is right.

3. **Build the eval and write the skill.** The eval tests the work against a test set, and that test set should come from the team's real work. The skill is a written account of how the job is done. Ask the people who do the work best to write down how they do it.

4. **Connect the systems and name the owners.** Give Claude access to the systems that the chosen process touches. Then name an owner for the skill, for the eval and for the results.

5. **Move up a stage when the evals say so.** After that, pick the next process.

The eval built in the third step drives the decision in the fifth. According to the guide, evals show when a process is ready for the next stage, and they also show when a new model can take over.